**While prototyping with Claude Opus 5.6, my stock lookup tool sometimes gets called with no `ticker`. Its description is four words long. Related?**

Probably. On the Claude API, an invalid tool call usually means that the model didn't have enough information to use the tool. While you're developing, expand the tool's `description` to cover what it does, when to use it and what each parameter means.

At run time, answer the bad call with a `tool_result` that states the problem and is flagged as an error, which lets Claude retry with corrections:

```json
{
  "type": "tool_result",
  "tool_use_id": "toolu_01A09q90qw90lq917835lq9",
  "content": "Missing required parameter: ticker",
  "is_error": true
}
```